Setting the library to ES256, switching the app to RS256, and verifying the signature yourself are the three approaches for Sign in with Claude (beta) ID tokens when the header's `alg` algorithm differs from what a library expects, or when there is no library. Take them in order and use the first that fits:

1. Set the library or service to ES256 when it expects RS256 yet can verify ES256.
2. Switch the app to RS256 when the library or service can't verify ES256.
3. Verify the signature yourself when no library selects the key for you.